**Q: How do I get Claude onto my Android home screen as a widget? Steps please.**

On a device running Android 8.0 Oreo or later, add the Claude widget this way:

1. Find an empty area of your home screen, then touch and hold it.
2. Tap "Widgets".
3. Look for "Claude" and tap it.
4. Drag the Claude widget to the spot where you want it.
5. Let go to drop it in place.

Once it is placed, you have buttons for a new chat, the camera and voice dictation on your home screen. Dragging the widget's edges resizes it if you want a different size.